**Lab exercise: try a revised prompt in a new Managed Agents session (Go)**

Goal: change a Claude Managed Agents agent with the Anthropic Go SDK, start a session on the resulting version, and give it a task. You need `client`, `ctx`, an existing `agent` and an `environment`. All calls sit under `client.Beta`.

1. Revise the agent. `BetaAgentUpdateParams` takes the version you currently hold plus the fields you are replacing. `Update` hands back the updated agent and an error.

```go
updatedAgent, err := client.Beta.Agents.Update(ctx, agent.ID, anthropic.BetaAgentUpdateParams{
    Version: anthropic.Int(agent.Version),
    System:  anthropic.String("You review Go code and explain each finding."),
})
if err != nil {
    panic(err)
}
```

2. Read the new number from `updatedAgent.Version` and pin a session to it. Go SDK 2.16.0 and earlier call the union field `OfBetaManagedAgentsAgents`.

```go
session, err := client.Beta.Sessions.New(ctx, anthropic.BetaSessionNewParams{
    Agent: anthropic.BetaSessionNewParamsAgentUnion{
        OfBetaManagedAgentsAgent: &anthropic.BetaManagedAgentsAgentParams{
            ID:      agent.ID,
            Version: anthropic.Int(updatedAgent.Version),
        },
    },
    EnvironmentID: environment.ID,
    Title:         anthropic.String("Prompt trial"),
    AsyncTools: anthropic.BetaManagedAgentsSessionAsyncToolsParamsUnion{
        OfEnabled: &anthropic.BetaManagedAgentsSessionAsyncToolsEnabledParams{},
    },
})
if err != nil {
    panic(err)
}
```

3. Open the event stream, then deliver the task. `Sessions.Events.Send` accepts a slice of event unions, and the `OfUserMessage` variant marks a message from the user. Its text travels in a `BetaManagedAgentsTextBlockParam` under `OfText`.

```go
stream := client.Beta.Sessions.Events.StreamEvents(ctx, session.ID, anthropic.BetaSessionEventStreamParams{})
defer stream.Close()

_, err = client.Beta.Sessions.Events.Send(ctx, session.ID, anthropic.BetaSessionEventSendParams{
    Events: []anthropic.BetaManagedAgentsEventParamsUnion{{
        OfUserMessage: &anthropic.BetaManagedAgentsUserMessageEventParams{
            Content: []anthropic.BetaManagedAgentsUserMessageEventParamsContentUnion{{
                OfText: &anthropic.BetaManagedAgentsTextBlockParam{
                    Text: "Review the auth module",
                },
            }},
        },
    }},
})
if err != nil {
    panic(err)
}
```

Check your work: did the `Update` call use `agent.Version`, the number from before the change, while the session used `updatedAgent.Version`?